Before sketching anything, a product designer at a museum software company spends an afternoon hunting for the official screen layout that an AI application must use to show collection records from a connected server. She holds up the project because she assumes that such a rule exists.

The Model Context Protocol (MCP) sets no such rule. The records are resources, meaning passive, read-only data that a server provides as context. Resources are application-driven: the AI application decides how it retrieves the available context, how it processes it, and how it presents it. The protocol doesn't mandate a specific UI pattern for resource discovery.

Her team's application can list what is available with `resources/list`, fetch contents with `resources/read`, and then choose to select relevant portions, search with embeddings, or pass everything to the model. The interface around those calls can be whatever suits the curators.